**After trimming my Claude eval from 150 cases to 30, do I ever run the other 120 again?**

Yes: the full 150 run twice. The 30 you kept are the K discriminating cases, and the improvement loop uses only those each round. The complete set runs once on the baseline and once on the final winner as confirmation.

Keep the two kinds of score apart. The 30-case subset and the 150-case set are different populations, so a number from one must not be compared with a number from the other. Judge each round's variants on their K-case scores, and make the final check by comparing the winner's full-set score with the baseline's full-set score.